**The wait tool's side effect on context**

The wait tool, which Claude calls when it has nothing else to do or say until an async result arrives, is declared in `tools` on the Claude Messages API. With it declared, the API might add a short paragraph to the system prompt. The paragraph uses some of the context window. It doesn't count toward input tokens, which sets it apart from the text that the API adds to running results and late results, where the tokens are counted.